**`kubectl -n cma delete pod` with `--grace-period=1`**

This command stops a self-hosted Claude Managed Agents sandbox on Kubernetes:

```bash
kubectl -n cma delete pod "${POD:-${SANDBOX:?}}" --grace-period=1
```

`POD` holds the pod's name and `SANDBOX` holds the sandbox's name. The pod is the only thing to delete. On GKE, the `/workspace` volume goes with the `sandbox` object, and on other Kubernetes it goes with the `sandboxclaim` and `sandbox` objects. A replacement pod can start once the pod is deleted.